An infrastructure engineer's runbook has a manual step after she registers an external key with her Anthropic organization: check the entry with a separate curl call. She is moving the whole runbook into a Rust program.

The Anthropic Rust SDK (`anthropic-sdk-rust`) covers it with `client.organization().external_keys()`. The check is `validate(ExternalKeyValidateParams)`, which calls `POST /v1/organizations/external_keys/{external_key_id}/validate` and returns `ExternalKeyValidateResponse`.

The remaining methods handle the other steps. `create(ExternalKeyCreateParams)` calls `POST /v1/organizations/external_keys`. `retrieve(ExternalKeyRetrieveParams)` sends `GET` and `update(ExternalKeyUpdateParams)` sends `POST` to `/v1/organizations/external_keys/{external_key_id}`. Those three return `ExternalKey`. `list(ExternalKeyListParams)` returns `Page<ExternalKey>`, and `delete(ExternalKeyDeleteParams)` returns `ExternalKeyDeleteResponse`.

```rust
// params is an ExternalKeyValidateParams
client.organization().external_keys().validate(params).await
```